**Wiring up yes and no buttons for budget requests**

Sofia is adding two buttons to her team's budget tool so that a manager can grant or turn down a colleague's ask for a higher spending cap. She assumed both buttons could share one result type.

With the Anthropic TypeScript SDK, each button maps to a method on `client.organization.spendLimits.increaseRequests`, the resource for spend limit increase requests, and the two return types differ. `approve(spendLimitIncreaseRequestID, { ...params })` POSTs to /v1/organizations/spend_limit_increase_requests/{spend_limit_increase_request_id}/approve and returns `IncreaseRequestApproveResponse`. `deny(spendLimitIncreaseRequestID, { ...params })` POSTs to /v1/organizations/spend_limit_increase_requests/{spend_limit_increase_request_id}/deny and returns a `SpendLimitIncreaseRequest`. Her handlers therefore need separate types.

```ts
// client is the Anthropic SDK client
const requests = client.organization.spendLimits.increaseRequests;
const approved = await requests.approve(firstRequestID, { ...approveParams }); // IncreaseRequestApproveResponse
const denied = await requests.deny(secondRequestID, { ...denyParams }); // SpendLimitIncreaseRequest
```